Hearing from a single department about its use of Claude, instead of from the whole organization, comes down to picking the group that corresponds to that department. Several groups can be selected together, and choosing all members reaches everyone. This choice is the audience step when creating a Claude survey, a beta feature on Enterprise plans. From that step, "Manage groups" takes the admin to the organization's group settings.